**Claude Desktop shows "Ask your IT team about your organization's SSH program". What does that card mean?**

The sign-in needed something typed, and Claude Desktop couldn't ask for it. This happens on Windows devices where an administrator named an OpenSSH client that isn't Microsoft's, such as the one in Git for Windows, for SSH remote sessions. With such a client, prompts for a password, one-time code, or key passphrase require a direct connection (no jump host or `ProxyCommand`, among other conditions) and a working `ssh-keygen.exe` beside the client.

When Claude Desktop can't prompt, only an SSH key that needs nothing typed signs in, and any other sign-in fails with this card. The `ssh.log` file in Claude Desktop's logs directory names the cause.